The owner of a small record shop has turned down three website mockups because each felt like a template with his logo pasted on. He wonders what attitude Claude is asked to bring when he requests a fourth.

Anthropic's frontend-design skill, in the anthropics/claude-plugins-official repository, sets a specific role. Claude is told to approach the work as the design lead at a studio known for giving every client a distinct visual identity that is not mistaken for anyone else's. The client it is told to imagine resembles the shop owner: someone who has already rejected cliché or templated proposals and is paying for a distinctive point of view.

From that role follow the instructions. Claude should make deliberate, opinionated choices about palette, typography and layout that are specific to this brief, and it should take aesthetic risk if the risk is justified.